# Permission settings in Claude Code

Claude Code decides what Claude may do with its tools through the `permissions` setting. Most keys under it can live in any of the four settings files: the user file `~/.claude/settings.json`, the project file `.claude/settings.json`, the local file `.claude/settings.local.json`, and the managed settings that an organization deploys. The keys below all have that scope unless noted.

## Rules and modes

Three kinds of rule apply to tool uses that you list. Entries in `permissions.allow` are approved with no prompt. Entries in `permissions.ask` make Claude Code prompt first. Entries in `permissions.deny` are blocked. Alongside the rules, `permissions.defaultMode` picks the permission mode that new sessions begin in, and `permissions.disableBypassPermissionsMode` switches off one of those modes, bypassPermissions.

## Widening file access

When Claude needs files that sit outside the current directory, `permissions.additionalDirectories` grants it file access to those directories.

## Narrowing file access

Two keys draw a boundary at the working directories, and both hold in every permission mode.

- With `permissions.blockReadsOutsideWorkingDirectories`, the file tools refuse to read anything outside the working directories.
- With `permissions.blockWritesOutsideWorkingDirectories`, three named tools, `Write`, `Edit`, and `NotebookEdit`, refuse paths outside the working directories. Some of Claude Code's own files are an exception to this block.

The read block has a companion key, `permissions.blockReadsExemptPaths`, which exempts particular folders or files from it. This key is the odd one out in scope. It is host only, which means that it takes effect solely through the `--settings` flag, the Agent SDK's `settings` option, or the SDK's `applyFlagSettings()` method. None of the four settings files can carry the exemption.